The `initial_events` field in the Field monitor deployment for Claude Managed Agents hands the agent its task. It is a list holding one event of `type: user.message`, and that event's `content` contains a `type: text` block asking for a scan of the past 7 days and this week's digest.

```yaml
initial_events:
  - type: user.message
    content:
      - type: text
        text: |-
          Run your scan for the past 7 days and write this week's digest.
```